Thinking blocks in a Claude Fable 5.1 conversation become invalid when something ahead of them in the history is changed. One easy way to cause this is tidying up: a harness strips last turn's reminder from `messages`, or rewords it, before the next request. Even a reminder that the Claude API has already hidden from the model counts. So removing or altering old turn-scoped system messages (`clear_at: "next_user_message"`, beta header `mid-conversation-system-clear-at-2026-08-21`) invalidates every thinking block that followed them.